A bakery's wholesale-ordering tool keeps a text file of Claude model IDs that someone updates by hand. The developer wants a small PHP command that prints the IDs straight from the Claude API, all of them, however many pages the listing spans.

In the Claude API PHP SDK, `$client->models->list()` returns a page, which is one slice of the results. Calling `pagingEachItem()` on that page fetches every item, so a single loop covers the whole list:

```php
foreach ($client->models->list()->pagingEachItem() as $model) {
    echo $model->id, "\n";
}
```

The page has a second method, `getItems()`, which returns the items of the current page only. It suits a quick peek at the first slice, but the bakery's command needs the complete set, so `pagingEachItem()` is the method to call.